**Who produces each credential in a Helm-deployed MCP tunnel**

Three pieces of credential material stand behind an MCP tunnel deployed on Kubernetes with Anthropic's Helm chart: the tunnel token, a certificate authority (CA) registered with Anthropic, and a server certificate. MCP tunnels on Claude Platform are in research preview. Who creates these pieces depends on how the chart authenticates to the Tunnels API.

Under programmatic access, the recommended option, the chart does the work. The operator provides a Workload Identity Federation rule scoped to `workspace:manage_tunnels`. The setup component then presents the cluster's projected ServiceAccount token through that rule, obtains the tunnel token, generates the CA and server certificate, registers the CA, and saves everything in a Kubernetes Secret. Nobody handles a secret by hand.

Later upkeep follows two separate mechanisms. A CronJob runs daily and renews the server certificate when needed. It works locally under its own ServiceAccount, whose name derives from the Helm `fullname`, and never contacts the Tunnels API. The chart grants the Kubernetes RBAC that it needs, so the federation rule can leave it out. Token rotation, by contrast, starts with the operator, who increments a value and upgrades the release:

```yaml
tunnel:
  tokenVersion: "2"   # was "1"; rotates the token on the next upgrade
```

Manual provisioning skips programmatic access and moves the initial steps to a person. The tunnel is always created in the Claude Console first, and its token and domain are both needed. The operator copies the token from the Console, generates the CA and server certificate with `openssl` 1.1.1 or later, registers the CA in the Console, and delivers the credentials to the cluster as Secrets.